An amateur football league runs its fixtures service in Java and its members' website in PHP. A volunteer copies the approval code for the scheduling agents from one to the other, and the field that names the tool call stops working.

The cause is capitalization. In Claude Managed Agents (beta, header `managed-agents-2026-04-01`), a `user.tool_confirmation` event answers a permission request and a `user.custom_tool_result` event returns a custom tool's output. Each carries an ID field that the SDKs spell differently:

| API field | Java | PHP | C# and Go |
| --- | --- | --- | --- |
| `tool_use_id` | `toolUseId` | `toolUseID` | `ToolUseID` |
| `custom_tool_use_id` | `customToolUseId` | `customToolUseID` | `CustomToolUseID` |

Java ends the names with `Id` and PHP ends them with `ID`, so the volunteer changes one letter in each. C# and Go also capitalize the first letter.